Early access on Claude Platform works per request: a new model capability or an experimental feature that hasn't yet entered the standard API can be reached by sending the right header value. Persistent agent memory in Claude Managed Agents, called memory stores and currently in beta, is one such feature. Its store requests carry `managed-agents-2026-04-01` on Amazon Bedrock and `agent-memory-2026-07-22` on the other three supported platforms. Values like these are called beta headers.